**Q: My notes refer to one drug by a code and my colleague's use a different name. I've heard Maven Bio can recognize both as the same thing. Is that right?**

Yes, that matches what the Maven Bio listing in the Claude marketplace describes. The Maven Bio connector resolves messy names, aliases and internal codes to canonical entities, meaning the standard record for a given item. The listing's own example is the pair "AZD6738" and "ceralasertib", which land on the same drug. Someone who types the code and someone who types the name reach one entity. In the workflow that the listing describes, this resolution comes first, before Claude pulls canonical records and reads the primary source.